A retired surveyor named Olu has just added a trading add-on to Claude and wants to know what it offers for getting started: instructions, keys, and some way to confirm that the connection is authorized.

He is using the Revolut X plugin from the Claude marketplace, made by Revolut LTD., which covers balances, orders, market analysis and strategy backtesting on Revolut X through natural language. Among its tools, the named functions that the plugin makes available in Claude, six concern setup and authentication:

```
get_instructions
get_trading_setup
generate_keypair
configure_api_key
get_cli_install_command
check_auth_status
```

The names map onto Olu's questions. For guidance there are `get_instructions` and `get_trading_setup`. For credentials there are `generate_keypair` and `configure_api_key`. The tool `get_cli_install_command` refers to a CLI, a command-line interface, and `check_auth_status` concerns authentication status.